Thinking budgets and sampling parameters are both rejected by Claude Opus 5.6, which affects Messages API code written for Claude Opus 4.6, 4.5, or 4.1. Replace each thinking budget with an effort level, and remove the sampling parameters. One platform step applies to the same three starting models: if you call the model through Claude Models on Google Cloud (Google managed), use a global or multi-region endpoint.